**A workshop scenario for observability and reliability work**

Participants who work on observability, infrastructure or platform reliability will find a scenario aimed at them in Anthropic's Agent SDK workshop. The goal is an agent that investigates incidents, executes runbooks and does deploy correlation, built from ready-made components with no code writing. Among the breakouts in the `02-breakouts` directory of `anthropics/agent-sdk-workshop`, this scenario is named `sre-agent/`.